**Q: We've got a pile of recordings to run through Zoom Scribe, and I'd love to get pinged by webhook rather than checking back constantly. What does the submit request look like?**

Submit a batch job to Zoom AI Services Scribe with `POST /aiservices/scribe/jobs`. Per the Zoom plugin's Scribe API reference, three top-level fields are required: `input`, `output` and `config`. For the webhook, the request optionally takes `notifications.webhook_url` and `notifications.secret`. A third optional field is `reference_id`. The response to the submission contains `job_id`, `state` and `submitted_at`. If you do want to check on a job yourself, `GET /aiservices/scribe/jobs/{jobId}` returns its status.